**The policy check in Claude Desktop SSH remote sessions**

The policy check is a test that Claude Desktop 3.6556.1 or later performs in SSH remote sessions, where Claude Code runs on a remote host. Claude Desktop asks Claude Code there which permission rules apply. Either of two results makes the check fail:

* Claude Code lists none of the deny and ask rules sent with the organization's policy as managed policy.
* Claude Code reports that it left out the organization's policy, and a limit from that policy is missing from the managed settings that Claude Code applies instead.